**A time limit that keeps counting while nothing moves**

On a self-hosted Claude Managed Agents server, an unpaused agent can begin a turn unprompted when a time limit expires on work that was frozen with it. That frozen work remains paused after the unpause, uses up its time allowance meanwhile, and moves again only when a message to the session asks the agent to resume it. Any such ending can start a turn. The objects involved are workflow runs. To avoid the unprompted turn, end them in every session before unpausing and confirm that they've left the list of open runs.